"Restart everything and hope" has become the routine at a property management firm whose maintenance agent schedules plumbers through a dispatch tool the firm built. Now and then the dispatch call gets no answer, and the on-call engineer reboots hosts without knowing why.

On a Claude Managed Agents self-hosted sandbox (a beta feature), two questions replace the reboot. When a custom tool call never returns and the session is `idle` with a `requires_action` stop reason, one of these is true:

1. The call needs your tool confirmation. The session is waiting for the firm's side to confirm the dispatch call.
2. No worker or client serves that tool. The agent asked for the dispatch tool, and nothing is in place to handle the request.

The engineer looks for an unconfirmed call and checks that a running worker or client serves the dispatch tool.